Every time an agent loop returns tool results to Claude Fable 5.1, the request should end with a reminder to ask for all independent tool calls in one response. The user message with the results comes first and a new copy of the reminder follows it, round after round. The Claude API offers a beta message type for this position, enabled by the header `mid-conversation-system-clear-at-2026-08-21`: an entry with `role: "system"` and `clear_at: "next_user_message"`, called a turn-scoped system message.